Triage references in Anthropic's On-Call Kit, published as the GitHub repository anthropics/oncall-kit, share a fixed structure of five parts. In order, they are Symptoms, First checks, Correlation table, Known causes and Escalation. Every row of the correlation table must carry provenance, meaning a record of where the pattern came from. The kit's fictional worked example for merge-queue trouble, `skills/triage/references/merge-queue.md`, is laid out this way, and the real reference that the `oncall-setup` Mine phase drafts from a team's history uses the same outline.